A product marketer takes over a launch channel in Slack from a colleague who has changed teams. A chart of campaign signups still arrives there every Monday, although the campaign is over. He has been scrolling past it, unsure what else is set to run or whether it can be stopped.

That chart is scheduled work in Claude Tag: someone once sent @Claude a message asking for a weekly campaign metrics digest, and the report has recurred since. Such work isn't permanent. Anything scheduled with Claude Tag can be listed later, which shows him what is set to run, and it can be canceled, which ends the digest he no longer needs.

If the next launch calls for a digest, one new message schedules it. That message should name a timezone, because schedules run in UTC, and the channel needs a data warehouse connection.